**Q: We're a small company on the Claude Team plan. I'd love for Okta to create accounts automatically through SCIM. Is that possible for us?**

SCIM provisioning from Okta isn't available on the Claude Team plan. It's offered only on Enterprise plans and eligible Console organizations. On a Team plan, you skip the SCIM step when setting up Okta single sign-on (SSO) and can use just-in-time (JIT) provisioning instead. With JIT, you assign people or groups to the Claude app in Okta, and each person is provisioned on their first SSO login. SSO with Okta itself is supported on Team plans. The Help Center article "Set up JIT or SCIM provisioning" covers the JIT setup.